A platform administrator, Wen, is tired of restarting delegated refactoring jobs in Claude Code by hand whenever the model behind them becomes unavailable.

A fallback model chain, a configured sequence of alternative models, addresses this for subagents, the helpers that Claude Code runs in their own context windows. When a chain is configured and a subagent meets a failure that the chain covers, such as its model being unavailable, Claude Code switches the subagent to the first model in the chain that accepts the request. The subagent carries on instead of ending on the error. The switch applies only to failures the chain covers.

Wen can tell that a switch happened because the subagent's report opens with this line:

```text
⚠ This agent switched to <model> because its earlier model could not be used.
```

A report that starts this way was finished on a fallback model.